**Questions and answers on deploying Claude Cowork, from Anthropic's webinar with PayPal**

*Was Claude Cowork presented as released or as upcoming?*
As released. Anthropic's on-demand webinar "Deploying Claude Cowork across the Enterprise — with PayPal" stated that Claude Cowork is generally available.

*Do engineers and knowledge workers need separate deployments?*
Not according to that webinar, which said that the Claude desktop app gives an organization one deployment for everyone. The division of labor within it was put this way: "Cowork for knowledge work, Code for engineering."

*With one deployment, does every team get the same capabilities?*
Admins can vary them. Role-based access controls allow groups to be created and custom roles to be assigned, so that each team's use of Cowork, Code, web search, connectors and more is scoped.

*What can an administrator use to monitor and control the deployment?*
Usage analytics appear in the admin dashboard and in the Analytics API. The monitoring and admin controls also include expanded OpenTelemetry support and granular permissions for connectors.

*What does PayPal contribute?*
PayPal speaks as a company that is rolling Cowork out across its teams. It covers what is working in that rollout and what it is watching, and it explains how the enterprise controls have shaped its deployment plan.

*Who speaks for PayPal?*
The featured PayPal speaker is Jarred Keneally, Senior Director of Product Management, AI Technology. He appears with two Anthropic speakers, John Lopus (Applied AI) and Amber Yin (Customer Success).